**Assistant `content` in a response that cites search results**

The `content` array of an assistant message from the Claude Messages API holds several `text` blocks when a supported model such as `claude-opus-5-6` cites `search_result` blocks (your own citable text, with citations enabled). A block that draws on a search result has a `citations` array. A connecting block can lack that field entirely, as the first block here does.

```json
{
  "role": "assistant",
  "content": [
    { "type": "text", "text": "According to the policy, " },
    {
      "type": "text",
      "text": "unused items can be returned within 30 days.",
      "citations": [
        {
          "type": "search_result_location",
          "cited_text": "Unused items can be returned within 30 days.",
          "source": "kb://article-1234",
          "title": "Return Policy",
          "search_result_index": 0,
          "start_block_index": 0,
          "end_block_index": 1
        }
      ]
    }
  ]
}
```